**Writing a test that asserts the thread costs equal the session cost. It's flaky. Should I add a tolerance?**

Drop the assertion, because the two numbers aren't meant to match. In a Claude Managed Agents (beta) multiagent session, per-thread `usage.list_cost` values do not sum to the session total, for two reasons. The session figure additionally includes session running time, and every figure is rounded independently. A rounding tolerance would address only the second of those.

The session-level `usage.list_cost` is the authoritative cost, so read that one whenever you need what the session cost. Keep in mind as well that `stats` and `usage` are optional on a `SessionThread`, the object describing one agent's thread, so a summing loop can meet threads with no `usage` at all.